A bicycle repair chain wants a page where customers describe a strange noise and get a likely cause from Claude. The agency building it proposes tucking the secret inside the site's bundled JavaScript, reasoning that few customers would look there.

Any person using a webpage can read a credential contained in that page's code, so this plan exposes it to every visitor. For a web app on the Claude API, the call belongs on the chain's own back end.

The typical arrangement has two hops. The front end sends the customer's description to the back end. The back end, which holds the credential, calls the Claude API and returns the answer to the page.

The back end should build a new request for that second hop. A browser request forwarded as it is keeps its `Origin` header, and the API then treats it as coming from a browser.